**Is there any official training for rolling out Claude Enterprise? I've just been handed the project and don't know where to begin.**

Yes. Claude Academy has a course called "Deploying Claude Enterprise with Confidence: The five decisions that shape your rollout." It teaches you to make the configuration decisions that shape how Claude works for your organization and to record them in a rollout plan that you keep afterward. The five decisions are Structure & Identity, Access, Governance, Spend, and Visibility. The course assumes no prior exposure, so someone newly assigned to the project can start with it. By the end you have your decisions written down, along with who owns each one, in a plan you can walk your stakeholders through at kickoff.